The finance team at a small game studio keeps a spreadsheet of the spending caps in its Anthropic organization, and nobody trusts that it is current. Lena, the studio's backend developer, offers to replace it with a Rust command that asks the API directly.

The Anthropic Rust SDK lists effective spend limits through `client.organization().spend_limits().effective()`. This resource has one method, `list`, which takes `EffectiveListParams` and calls `GET /v1/organizations/spend_limits/effective`. Awaiting the call returns `Page<SpendSummary>`, a page of `SpendSummary` records. The record type is named after the summary and not after the limit, so `SpendSummary` is the type that Lena's formatting code works with. Because `list` is the only method on `effective()`, her command reads through this resource and changes nothing.

```rust
// params: EffectiveListParams -> Page<SpendSummary>
client.organization().spend_limits().effective().list(params).await
```